**Forum thread: "Our Claude Opus 4.6 agent feels slow. Where is the time going?"**

**Question (late February 2026).** Our travel-comparison agent runs on Claude Opus 4.6 through the Claude API. It searches the web, calls a dozen internal tools in sequence, then writes a long answer. What can we change?

**Accepted answer.** Find out which stage is the bottleneck, because each has its own feature.

If the wait is in writing the answer, look at fast mode. Anthropic released it on February 7, 2026 for Claude Opus 4.6. It was used through the `speed` parameter and generated output tokens up to 2.5x as fast. It was a research preview, it carried premium pricing, and access at launch went through a waitlist, so you could not simply switch it on.

If the wait is in the chain of tool calls, try programmatic tool calling, which lets Claude call tools from within code execution. It launched in beta on November 24, 2025 to reduce latency and token usage in multi-tool workflows, and from February 17, 2026 it needed no beta header.

If search results are bloating the context, note the February 17, 2026 addition of dynamic filtering to web search and web fetch. It uses code execution to filter results before they reach the context window, which improves performance and reduces token cost. The same release made API code execution free when used with either tool; standalone use has its own pricing.

If the responses are more thorough than you need, use the effort parameter, which trades thoroughness against efficiency. It began as a beta for Claude Opus 4.5 on November 24, 2025. On February 5, 2026 it gained Claude Opus 4.6 support, dropped its beta header, and replaced `budget_tokens` for controlling thinking depth on new models.